**Is there a setting I can drop in the config file to let sessions read a protected store in the Windows profile?**

Not in the configuration. Anthropic Sandbox Runtime on Windows (alpha) lets an embedding program open a protected profile store, one excluded from the profile read grant, for reading only by passing the path to `initialize()` itself:

```js
SandboxManager.initialize(config, askCallback, false, { dangerouslyAllowReadOfProfileExclusions: [path] })
```

The option `dangerouslyAllowReadOfProfileExclusions` is not a configuration key. It admits an `allowRead` path that is a protected path or lies inside one. It never admits a write root, and it never admits any path above an exclusion.